Trying a different system prompt, model or tool list for one run does not require defining a second agent in Claude Managed Agents. Normally `model`, `system` and `tools` are read from the agent object, but a single session can substitute its own values, and the substitution applies to that session alone. In TypeScript, the developer does this when calling `client.beta.sessions.create`, by giving the `agent` field the form called `agent_with_overrides`.